**Filenames that break a plugin upload**

*Which of these are OK in a plugin upload: `docs/Guide (v2).md`, `docs/Q&A.md`, `../shared/util.py`, `bin/run`, and both `Setup.md` and `setup.md`?*

For the Claude Enterprise Plugins API, taking them in order:

- `docs/Guide (v2).md` is fine. Paths may use letters, digits, spaces and `_ . - / ( ) ,`.
- `docs/Q&A.md` fails, since `&` is outside that set.
- `../shared/util.py` fails. Paths have to be relative and contain no `..`.
- `bin/run` fails, because no file may live under a top-level `bin/` directory. Move executables to another directory.
- `Setup.md` and `setup.md` can't both be uploaded. Two paths may not differ only in letter case, Unicode normalization, or trailing dots and spaces.

A violation gets a `400`, and no plugin or version is stored.